Conversations with Claude, uploaded files and usage patterns in a Team or Enterprise account can reach the organization that holds the plan. A member who chats with Claude or attaches a document in a Claude for Work account should know that the organization's designated Primary Owner is able to request access to that user data. The mechanism for such a request is a data export, which may include any of those three kinds of information.